Nine minutes went by in testing without anything queuing a refused Claude Managed Agents session again. Such a session remains parked on the tool call where it was turned away, and its work item is stuck in `stopping`: the poller requested a graceful stop, and there is no worker left to complete it. This is the API-side cost incurred when the dispatcher of openshell-policy, the NVIDIA OpenShell reference in anthropics/claude-quickstarts, refuses a session that a stop covers.